**I asked to join my company's organization while signing up for the Claude Console, but I'm not in yet. Am I just stuck waiting?**

An organization that uses the "Require admin approval" mode for organization discovery doesn't add you at the moment you ask. Organization discovery is the feature that offered you your company's organization during signup. In this mode, your request goes to an admin, who reviews and approves each join request individually, and people aren't added until an admin approves.

You aren't stuck in the meantime. You can choose to continue with a personal account until the request is approved or denied. The other mode, "Approve automatically," adds people immediately when they ask to join.